**Q: I assumed it's best for people to DM the Claude Tag data bot so channels stay quiet. Is that what Anthropic suggests?**

It suggests the opposite. Anthropic's data team, writing on August 13, 2026 about its Claude Tag analytics agent, recommends keeping the agent in shared Slack channels and keeping the work in threads instead of DMs. People reading along pick up what broke, why, and how it got fixed without anyone writing a summary. Anyone who knows something useful can jump in and contribute. The thread can also function as a reviewable historical record. The team says its most effective Claude Tag threads usually have multiple people in them, adding ideas and context while Claude handles the legwork.